**MCP App tool calls in Code sessions, for user-added local servers**

The MCP App (an interactive widget shown in place of a plain-text tool result) of a local MCP server that the user added in Claude Desktop on 3P can call its own server's tools with no approval prompt. This holds in a Code session on the device or in WSL. From Claude Desktop 19.28495.1, it includes tools that the user turned off or set to **Blocked** for Claude. Organization settings still apply: Claude Desktop refuses calls to tools that they block, and it handles tools that they set to `ask` separately.